**`content_block_start` for a `tool_use` block**

`content_block_start` is the streaming event that opens a content block in the Claude Messages API. For a `tool_use` block, which carries Claude's call to a tool, the event contains `input: {}`. That empty object is a placeholder and does not hold the tool's arguments. The real input follows in a series of `input_json_delta` events, each with a string fragment in `partial_json`. A client concatenates the fragments and parses the result when the block closes. This holds with and without fine-grained tool streaming (`eager_input_streaming`).